**Do I need claude.ai at all for Compliance API setup? Our org exists only in Claude Console, uses the Claude API, and has no parent.**

No. For a standalone Claude Console organization on the Claude API, both steps happen in Claude Console, provided the organization is eligible for self-service access.

1. An organization admin opens the Compliance page at `platform.claude.com/data-controls/compliance` and turns on the **Compliance API** toggle. The change takes effect immediately.
2. The admin then creates a new Admin API key, which reaches the Activity Feed.

Compliance Access Keys, the ones created in claude.ai, are available only to organizations in a Claude Enterprise tenant, so the steps for them don't apply to you.